**Sequence and send-on-behalf tools in the Claude marketplace**

Three tool names that combine candidates with sequences are `list_sequence_candidates`, `manage_candidate_sequence` and `find_candidate_in_sequences`. Two more, `list_sequences` and `manage_sequence`, mention sequences alone, and `list_send_on_behalf_permissions` accompanies the group. The plugin that supplies all six is Metaview, a recruiting platform that can be added to Claude through the Claude marketplace on claude.com.